# Decision guide: choosing a Claude Desktop home in Claude for Government

The **Claude Desktop home** setting, under **Product availability** on the admin portal's **Config** page, chooses what members see in Claude Desktop. Anthropic sets its default, and it applies to Claude Desktop 1.52386.0 or later.

| You want members to see | Choose |
| - | - |
| Chat and Cowork (longer tasks that Claude works through on its own) combined | **Standard** |
| Chat | **Simple** |
| Chat without Advanced file analysis | **Chat only** |
| Code only | **Off** |
| Whatever the Chat, file analysis, and Cowork switches say | **Separate settings** |

Any option your agency picks other than **Separate settings** overrides those switches, unless a level above has locked one of them.

**If you lean toward Separate settings,** know what the two Chat switches control. **Chat in Claude Desktop** is on by default and covers quick questions and drafting; members without it cannot open their existing chats. **Advanced file analysis in Chat**, also on by default, lets Claude run code in a sandbox for data analysis in Chat. It takes effect only where **Shell commands** and **Chat in Claude Desktop** are both on. Without it, Claude cannot read Word, Excel, or PowerPoint files attached in Chat or kept in a skill.

**If your members have Cowork,** account for a dated exception. From November 10, 2026, members whose settings give them Cowork get the **Standard** home in Claude Desktop 4.29.0 or later. For them, switching off Chat or Advanced file analysis does nothing.

Make the change on the **Config** page. Do not use `desktopHome` in a device management profile to change the home.